# Code review: JWT client credentials with the MCP TypeScript SDK

A pull request connects a backend service to an MCP server through the OAuth Client Credentials extension (`io.modelcontextprotocol/oauth-client-credentials`), which lets an automated client authenticate with no user present.

```typescript
import {
  Client,
  PrivateKeyJwtProvider,
  StreamableHTTPClientTransport,
} from "@modelcontextprotocol/client";

const provider = new PrivateKeyJwtProvider({
  clientId: "my-service",
  privateKey: process.env.CLIENT_PRIVATE_KEY_PEM,
  algorithm: "RS256",
  expectedIssuer: "https://auth.example.com",
});

const client = new Client(
  { name: "my-service", version: "1.0.0" },
  { capabilities: {} },
);

const transport = new StreamableHTTPClientTransport(
  new URL("https://mcp.example.com/mcp"),
  { authProvider: provider },
);

await client.connect(transport);
```

**Comment on the description.** The author wrote that client credentials authentication is on by default in MCP. Please correct that. Every MCP extension is opt-in and never active by default, this one included. In this code the setup is explicit: the provider is created and handed to the transport through `authProvider`.

**Comment on the credential format.** Signing with a private key means the service uses JWT Bearer Assertions, the format the extension recommends. The client signs a JWT as proof of identity, and the authorization server validates it with the client's registered public key. Cite RFC 7523 in the description, because that RFC specifies the assertion format.

**Comment on `expectedIssuer`.** Keep it. Pinning the issuer of the authorization server that provisioned the credentials makes the client refuse to send them to any other authorization server that the MCP server might advertise.

**Comment on conformance.** The author asked where the binding rules are written. The normative requirements are in the extension's full technical specification, found in the `ext-auth` repository at `specification/stable/oauth-client-credentials/2026-07-28/oauth-client-credentials.mdx`. Use it to settle any disagreement about what the extension demands.